# Questions and Answers on What Claude Can See in Sandstone

**What is Sandstone?**
Sandstone calls itself the home for AI-native legal departments and says that it was built by legal experts and GCs, meaning general counsels. It brings every request, document, company and person tied to legal work together in one system. A Sandstone connector for Claude is listed on the Claude marketplace.

**Does connecting Claude reveal more than the user can already see?**
It does not. Through the connector, Claude sees only what the user can already see in Sandstone. If two colleagues have different permissions, Claude's view for each of them follows that person's own view.

**Which records can Claude look up?**
Claude can look up requests, tasks, documents, companies, people and teams, provided that they are visible to the user.

**How does the connector reach Sandstone?**
It goes through the Sandstone API, a GraphQL API. The connection is limited to the workspace and permissions of the user who is signed in, which matches the rule that Claude's view is the user's view.

**Which tools does the connector give Claude?**
There are three of them, named `execute`, `introspect` and `search`.

**Where can an IT team read more?**
The connector's technical documentation is at https://docs.sandstone.com/mcp.